Validated tool parameters are within reach on one 5-series Haiku model, `claude-haiku-5-5`, and on three 5-series models in each of four other families. Sonnet offers `claude-sonnet-5`, `claude-sonnet-5-5` and `claude-sonnet-5-6`. Opus offers `claude-opus-5`, `claude-opus-5-5` and `claude-opus-5-6`. Mythos has `claude-mythos-5`, `claude-mythos-5-1` and `claude-mythos-5-2`, while Fable has `claude-fable-5`, `claude-fable-5-1` and `claude-fable-5-2`. Support also extends to `claude-mythos-preview`. On each of them, the Claude API feature to enable is strict tool use, through `strict: true` on the tool definition.